**Recipe: answer Claude's bash requests and know when to stop**

*You need* a `response` from the Python SDK whose request included the bash tool (`bash_20250124`), plus a `bash_session` object that wraps a persistent shell and offers `restart()` and `execute_command(command)`.

*First, build the results.* Each `tool_use` block named `bash` asks either for a command or for a restart:

```python
tool_results = []
for content in response.content:
    if content.type == "tool_use" and content.name == "bash":
        if content.input.get("restart"):
            bash_session.restart()
            result = "Bash session restarted"
        else:
            command = content.input.get("command")
            result = bash_session.execute_command(command)

        tool_results.append(
            {"type": "tool_result", "tool_use_id": content.id, "content": result}
        )
```

Both branches end in the same append, so every block receives exactly one `tool_result`. The full list travels in the next `user` message.

*Next, extend the conversation.* Suppose the user asked `claude-opus-5-6` to list the Python files in the current directory. The follow-up `messages` then has three entries:

1. The user's request comes first.
2. The assistant turn follows, with its `tool_use` block and the input `{"command": "ls *.py"}`.
3. A `user` turn closes the list. Its `tool_result` carries that block's ID in `tool_use_id` and `"analysis.py\nprocess_data.py\n"` in `content`.

Keep `tools=[{"type": "bash_20250124", "name": "bash"}]` on this request as well.

*Last, read `stop_reason`.* With the output in hand, Claude may request a further command in the same session, or it may complete its answer. A `stop_reason` of `tool_use` means the application builds results and replies again. The cycle repeats for as long as that value comes back.